**My handler matches on the text "the settings changed while this request ran" to catch Claude Tag setup conflicts. That's the only message for it, right?**

There are three. The Claude Tag API error `slack_channel_set_up_settings_conflict` (status `409`) arrives with one of these messages:

```text
the settings changed while this request ran; read them again and retry
```

```text
the place was removed while this request ran; read it again and retry
```

```text
the channel changed while this request ran
```

In these messages, "place" means a channel or workspace. Matching on `error.details.error_code` catches all three. Each means that another change overlapped your channel setup request and might have removed or replaced the channel, so don't rely on the returned ID. The API is in beta for Claude Enterprise organizations only.